Whenever a new model is announced, a cancer genomics researcher reads the published scores and still can't tell whether to change how he works. The Claude Academy course AI Fluency for Scientists (beta) makes the point that new models come out often and their public scores say little about your own work. Its answer is a personal benchmark, a repeatable way to measure whether AI is getting better at the tasks you care about. Learners build one with five tasks. With it, the researcher can tell in minutes whether a newly released model is better at his work. The course's last part, "Set benchmarks for the progress that matters to you," also has him decide in advance what he will do when that happens.